Warm-cache measurement is the valid way to test a prompt caching diff on the Claude API. It has two parts: send the sample requests sequentially, and count cost from the second request onward. Skipping either part lets cache writes, which are billed at 1.25x, dominate the total. Caching is a free win (it lowers spend without lowering output quality), yet a test made up mostly of writes reports it as a regression and can lead to reverting a change that should stay.